**Which index settings to use for keyword ranking**

A backend engineer at a publishing house has Elasticsearch running and wants it to rank manuscript excerpts by matching words before Claude answers editors' questions. He is staring at an empty index definition and does not know what belongs in it.

The Claude Cookbook guide "Enhancing RAG with contextual retrieval" (September 13, 2024) gives a working example in Python for Contextual BM25, a keyword search over each chunk and its generated context. Its index has three settings. The default analyzer has type `english`, the default similarity has type `BM25`, and the query cache is turned off with `index.queries.cache.enabled` set to `False`.

```python
settings = {
    "analysis": {"analyzer": {"default": {"type": "english"}}},
    "similarity": {"default": {"type": "BM25"}},
    "index.queries.cache.enabled": False,
}
```

BM25 improves on TF-IDF by accounting for document length and term saturation. The engineer passes this dictionary as `settings` when he creates the index.